# Worked Example: Is This Engineer Ready to Learn MCP?

An engineer named Dana has been asked to connect Claude to several external tools and services, and she wants to avoid a pile of boilerplate integration code. That goal matches the audience of the Claude Academy course "Introduction to Model Context Protocol," a 1-hour course with 1 quiz on the Model Context Protocol (MCP).

**Step 1: compare the goal with the content.** The course teaches building MCP servers and MCP clients from scratch using the Python SDK. Dana would learn both sides: servers that expose the three core primitives (tools, resources, and prompts) and clients that consume them. Her project needs both a server and a client, so the scope fits.

**Step 2: check the prerequisites.**

| Prerequisite | Dana's position |
|---|---|
| Basic Python programming experience | She writes Python at work. |
| Understanding of async/await patterns | She has never used them. |
| Familiarity with API concepts | She calls APIs regularly. |
| An Anthropic API key | She does not have one yet. |

**Step 3: close the gaps.** Two items are missing. The course expects an understanding of async/await before the start, so Dana studies those patterns first. The Anthropic API key is needed for the chat application that learners run in later lessons, so she obtains one as well.

**Result.** With async/await reviewed and a key in hand, Dana meets all four prerequisites and can begin with the opening lessons on MCP's architecture.